**How `patch_artifacts.py` validates `confirmed`**

`patch_artifacts.py`, the renderer of patch products in the Claude Security plugin for Claude Code, checks the `confirmed` field of `patches.json`, whose false value marks a finding declined as not confirmed. The script refuses the record if `confirmed` is neither true nor false, if it is false on a unit that is not declined, or if it is false beside a `still_reachable` attack path. The plugin's patch specification says a refusal is corrected and the script rerun, never worked around.